**Why threads stop at different moments when the budget runs out**

When spending reaches the cap in a Claude Managed Agents (beta) session where a coordinator delegates to subagents, the agents do not all halt together. Each agent's thread pauses on its own, and a thread with a request underway can finish it after a sibling has paused. The paused threads carry `stop_reason: budget_reached`. Should some thread be waiting on `requires_action` at that time, that wait takes priority over the budget cap at the level of the session.